On a nonprofit's volunteer signup page, the labels are vague, the button reads "Go," and a mistyped address produces only "Error." The communications coordinator knows the wording needs work but is unsure how many small pieces of text a form contains. Form Design & Copy, a plugin from Automations.app in the Claude plugin marketplace, writes this kind of form copy. Its listing names five pieces: field labels, CTAs (calls to action, such as the text on a submit button), consent copy, validation errors (the messages shown when an entry is not accepted), and thank-you messages. With it, the coordinator can replace the unclear labels, rewrite the button, turn "Error" into a specific validation message, and add a thank-you message for people who finish signing up.